**Q: I'm moving my `AnthropicFoundry` client from an API key to Microsoft Entra. I figured `resource` was part of the key setup, so can I drop it? What goes in it anyway?**

Keep it. In the TypeScript package `@anthropic-ai/foundry-sdk`, which reaches Claude through Microsoft Azure AI Foundry, `resource` holds the name of your Foundry resource, such as `'example-resource'`. It is passed to the `AnthropicFoundry` constructor in the API key setup and also in the Azure AD (Microsoft Entra) token provider setup. Only the credential option changes:

```ts
const keyClient = new AnthropicFoundry({
  apiKey: process.env.ANTHROPIC_FOUNDRY_API_KEY,
  resource: 'example-resource',
});

const entraClient = new AnthropicFoundry({
  azureADTokenProvider,
  resource: 'example-resource',
});
```

Here `azureADTokenProvider` is the value returned by `getBearerTokenProvider` from `@azure/identity`.